An analyst at a family office is preparing background checks on several possible investments. Her complaint is practical: the research she relies on lives in one place, the AI assistant she drafts with lives in another, and she copies between them.

Morningstar Credit Analytics, listed in the Claude marketplace, addresses that gap. According to Morningstar's listing, it is an MCP-powered connector, meaning a link through which an AI application such as Claude reaches an outside service's tools. Morningstar says that the connector integrates its investment data and independent research directly into AI workflows. The listing names three kinds of work it is meant to support: investment decisions, due diligence and portfolio strategy. The analyst's task falls under due diligence. To set it up, she selects "Add to Claude" on the listing page at claude.com.